A consultancy builds a Go chatbot for museum visitors and sells it to several institutions. One museum buys model access through Microsoft, another through Amazon, a third through Google, and the lead engineer is about to hand-write an HTTP adapter for each.

Those adapters are unnecessary, because the Anthropic Go SDK already has one subpackage per cloud platform under the module path `github.com/anthropics/anthropic-sdk-go/v2`:

- `foundry` covers Microsoft Foundry.
- `bedrock` covers Amazon Bedrock.
- `aws` covers Claude Platform on AWS (beta).
- `vertex` covers Claude Models on Google Cloud (Google managed).
- `googlecloud` covers Claude Models on Google Cloud (Anthropic managed), also in beta.

Amazon and Google each map to two packages, so the engineer asks each museum which offering it uses. A museum on Amazon Bedrock gets this import:

```go
import "github.com/anthropics/anthropic-sdk-go/v2/bedrock"
```